To print shipping labels, a craft marketplace's agent calls a carrier API from a script, and the team planned to hand over the carrier token as an environment variable stored in a vault. The tools, however, are going to run inside the marketplace's own network.

That plan works only in a Claude Managed Agents (beta) `cloud` environment. There, a vault credential of type `environment_variable` has its secret substituted at the network egress that Anthropic manages. A `self_hosted` environment sends sandbox traffic out through the developer's own egress, which leaves Anthropic no point at which to swap the secret in. This credential type is therefore not yet supported for self-hosted sandboxes.

Two alternatives are available to the marketplace: MCP credentials, or a custom tool that runs host-side and makes the carrier call there.